`self.model` and `self.system` are the fixed settings in `ConversationManager`, a class you write yourself around the Anthropic Python SDK for multi-turn chat with Claude. The constructor assigns them once. Every API call then reuses them as `model=self.model` and `system=self.system`. The attribute that changes is `self.messages`, which starts empty and lengthens with each turn.

```python
def __init__(self, client: anthropic.Anthropic, model: str, system: str = None):
    self.client = client
    self.model = model
    self.system = system
    self.messages = []

# inside send():
response = self.client.messages.create(
    model=self.model,
    max_tokens=kwargs.get("max_tokens", 16000),
    system=self.system,
    messages=self.messages,
    **kwargs
)
```